An AI contract assessment is not legal advice, and one Claude marketplace plugin says so on its output. Its listing states: "All AI-generated analysis includes confidence scores and clear disclaimers that it does not constitute legal advice." The statement describes the LegalZoom plugin, so going by that listing, a user reading its contract analysis should see both a confidence score and the disclaimer.